`suspicious` is an optional field on a `Variant`, the object for one compared version in the hillclimb/v2 `state.json` schema. Its value is an object holding a single string, `note`. Once the field is set, the renderer that builds the eval's `report.html` shows a WARNING badge with a tooltip for that variant.

```ts
suspicious?: { note: string }
```